**A recorded comparison with and without a batch tool**

Adding a batch tool, which wraps multiple tool invocations in one call, changed nothing in the run recorded for a Claude Cookbook recipe dated March 5, 2025. The prompt was "What's the weather and time in San Francisco?". With only `get_weather` and `get_time` available, both were requested in the same assistant turn, and with the batch tool also available, they were again called directly and in parallel. Other prompts or models may behave differently. The Claude API model used for the recording was `claude-sonnet-5-5`.